**Ten seconds, or up to two minutes**

When an npm-installed Claude Code (v2.1.257 or later) can't run its binary to launch the background service, it doesn't give up immediately. It retries for up to ten seconds, and for as long as two minutes if an npm install of Claude Code is visibly still in progress, which covers another Claude Code process downloading an update. Should the install run past that, the failure names the update instead of the bare code: `Claude Code is being updated by npm on this machine (still not runnable after 2 min, EACCES) — try again when the update finishes`.